Creating events, issuing tickets, and managing orders, discounts and products are all tasks an event organiser carries out in a box office account. For organisers whose box office account is with Ticket Tailor, tools for interacting with it from Claude come from the Ticket Tailor plugin. The plugin's own marketplace listing makes the claim that its coverage extends to nearly every aspect of event ticketing.